`ComponentProps` is the TypeScript type for the props of a custom React component in the email-agent demo (anthropics/claude-agent-sdk-demos). It is imported from `'./ComponentRegistry'` and supplies `state`, the current UI state data, and `onAction`, which triggers an action from the component. Custom components live in `client/components/custom/`.

```typescript
// client/components/custom/MyComponent.tsx
import React from 'react';
import type { ComponentProps } from './ComponentRegistry';

interface MyState {
  items: Array<{ id: string; name: string }>;
  count: number;
}

export const MyComponent: React.FC<ComponentProps<MyState>> = ({ state, onAction }) => {
  return (
    <div>
      <div>Count: {state.count}</div>
      {state.items.map(item => (
        <div key={item.id}>{item.name}</div>
      ))}
    </div>
  );
};
```